A gym owner sees a bank balance in a report and still can't tell whether it's good news. The artifact style guide of Anthropic's Small Business plugin has a component for this, the stat tile. It shows the one number that matters, large, with a plain-English line under it and not just a label.

```html
<div class="stat-tile">
  <div class="stat-figure">USD 18,240</div>
  <div class="stat-label">Cash on hand</div>
  <p class="stat-context">About 11 weeks of runway at current burn.</p>
</div>
```

`.stat-figure` uses the monospace font `--font-mono`, the largest size `--text-3xl`, and `tabular-nums`. `.stat-label` names the figure, and `.stat-context` explains it. According to the guide, the context line is what makes the tile useful: "a number alone is not an answer." The `USD` here only illustrates the shape; a real page carries the business's own ISO currency code.